Marcus manages Macs for a publishing house on an Enterprise plan. His first plan for distributing the Claude app was to put the drag-and-drop download on a shared drive and email instructions to two hundred editors. A week later, half of them have not installed it.

The installer package suits his job better. Claude Desktop for macOS is offered as a `.dmg`, which is a drag-and-drop installation, and as a `.pkg`, the standard macOS installer package. For enterprise deployment the `.pkg` is the recommended format.

It is also the file that the managed route uses. An administrator on a Team or Enterprise plan uploads the PKG to a mobile device management (MDM) solution, namely Jamf, Kandji or Microsoft Intune, and deploys it to the target machines. Marcus can do that and retire the email instructions.